`ZoomSDKJoinWebinarParam` is the object that the iOS Zoom Meeting SDK uses to join a webinar in the Zoom plugin's webinars reference. It holds the webinar number, user name, email and password, plus `webinarToken` if the user registered, and it is passed to `meetingService.joinWebinar(with:)`.

```swift
let joinParam = ZoomSDKJoinWebinarParam()
joinParam.webinarNumber = webinarNumber
joinParam.userName = "Attendee"
joinParam.userEmail = "attendee@example.com"
joinParam.webinarPassword = password
joinParam.webinarToken = registrantToken  // If registered

meetingService.joinWebinar(with: joinParam)
```

Android instead reuses the meeting join API, filling `JoinMeetingParams` with `meetingNo` (the webinar ID), `displayName` and `password` and calling `meetingService.joinMeetingWithParams(context, joinParams, JoinMeetingOptions())`.